Oleg builds a tool that launches Claude Code and hands it setup details in an opening request. When he also sent the process to the background, it used to start with those details silently missing. After an update, the launch was rejected outright. His command looked like this:

```bash
claude --await-initialize --bg
```

Claude Code 2.1.326 (November 16, 2026) changed `--await-initialize` to be refused when combined with `--bg` or with `--worktree --tmux`. Those modes never read the initialize request, so earlier versions started without the fields that the request carries. The refusal exposes a combination that had not been delivering his fields in the first place. Oleg has to choose: if he needs the initialize request's fields, he launches without `--bg` and without `--worktree --tmux`; if he needs one of those modes, he drops `--await-initialize`.